**Q: I added a hook and an MCP server in Code while in 3P mode, and now they show up in my terminal too. Do the desktop modes not have their own setup?**

For Code, they share one setup. `~/.claude/` and `~/.claude.json` hold Claude Code's configuration, such as skills, plugins, hooks, permission rules, trusted folders, and MCP servers. Three places use it: **Code** in Claude Desktop on third-party (3P), **Code** in standard Claude Desktop, and Claude Code in the terminal.

Sign-ins follow the same pattern. When you sign in to an MCP server from **Code**, the sign-in goes into Claude Code's own credential store, and all three share that store as well.